Whenever her build agent halts a background job, release engineer Amara wants a line in the team's activity log saying what was halted. So far she has kept her own table mapping job IDs to commands and looked each one up afterward.

The result of the `TaskStop` built-in tool already describes the stopped task. In the Python Agent SDK, the tool's output has four fields: `message` is a status message about the operation, `task_id` is the ID of the task that was stopped, `task_type` is that task's type, and `command` is its command or description.

```python
def log_stop(result):
    command = result.get("command") or "no command recorded"
    print(result["task_id"], result["task_type"], command, result["message"])
```

The first three fields are strings. Because `command` is typed `str | None`, Amara's log line needs a fallback for the case where it is empty.